**Q: What happens if I never set `deploymentOrganizationUuid`?**

That depends on how Claude Desktop on 3P (third-party deployments) connects. The key normally holds a UUID that you generate, which tags telemetry and under which users' local data is stored. With it unset, the app falls back to the organization of your Anthropic sign-in, where the connection has one.

For a connection without one, local data goes under a placeholder UUID that other unconfigured deployments share. Telemetry in that case is tagged either with a value the app derives from your connection settings or with the same placeholder. The key is available since version 1.2581.0, and the Admin Console sets it automatically.